From the caller's side, server-side fallback (a Claude API beta) keeps the exchange to one request and one response. If a safety classifier refuses the first model and the API retries on a model from `fallbacks`, the caller still receives a single response. That response is not guaranteed to be an answer. With `"default"` routing, which goes only one level deep, a refusal from the selected fallback model becomes the response.